A cost limit checked only against the main agent misses part of the bill once a Claude API task is divided among concurrent requests. Every one of those requests reads a context of its own, and the ones that go out at the same moment get no shared prompt cache. Such requests are called subagents, and their spending should be added to the main agent's before the total is compared with the limit.